While investigating a flagged request from a car-rental support bot on Claude Platform, an engineer finds that the conversation text is missing, both from storage and over HTTP. The change log shows that a colleague had switched off an interface for a few days, reasoning that the team reads only files.

The interface was the Compliance API. Under Enterprise Frontier Safeguards (beta), it should stay on for platforms that have the Safety Cases API, even when a team uses only files. Turning it off has effects that include these two. A workspace with no Case bucket, the customer's own bucket for readable Safety Cases and Transcripts, gets no Safety Cases while it is off. And on Claude Platform, a request sent while it is off has no Transcript in the Case bucket or through the Safety Cases API. The second effect explains the gap. The engineer turns the Compliance API back on and leaves it on.